Holiday season is close, and Beatriz, who handles operations for a coffee accessories brand, fears that the best-selling grinder will run out in Amazon's warehouses. She needs to know how real the risk is and what she can do about it.

The Amazon Selling Partner plugin has a command for this check:

```
/sp-stockout-check
```

Available in beta on the Claude marketplace, the plugin connects an Amazon Seller Central account to Claude. According to its listing, `/sp-stockout-check` checks a seller's FBA inventory, the stock in Amazon's fulfillment network, for stockout risk, meaning the risk of running out. It then offers two kinds of options: restock options and price options.

These come with the condition "with your approval," so the decision on restocking the grinder or adjusting its price stays with Beatriz as the person running the account.